A chat product and a phone product can call for different Claude agent settings because each is judged on the wait its own users feel. For a phone line that wait is the delay until the first visible token, taken at the 90th percentile (p90 TTFT). For a chat agent it is the median time until the full response is complete (p50 TTLT). Settings that miss the accuracy bar are discarded, and the quickest remaining one is chosen. The Claude latency optimization cookbook of November 2, 2026 adopted this per-product rule after none of its 32 tested settings led on all measures.